An app's name in Linked billing (beta on Claude Platform) is what customers read when they approve the link, so the product's own name belongs at the front, as in "Example Analytics for Claude". Two restrictions apply. The first word can't be "Claude", "Anthropic", or something that looks like either, and the word "official" can't sit next to "Claude" or "Anthropic".